# Troubleshooting: users are in the SCIM directory but aren't Claude members

**Applies to:** Claude Enterprise organizations using SCIM directory sync, the provisioning mode that creates and removes accounts from Identity Provider (IdP) assignments without waiting for users to log in. SCIM is not available on Team plans.

**Symptom:** People are assigned correctly in the IdP, yet they are missing from the organization's members in Claude.

**Confirm the symptom.** Click "Manage SCIM" and view the Directory, which lists the users synced from your IdP. Those are the users due to be provisioned to Claude or Console. If the missing people appear in this list, the sync from the IdP reached Anthropic and the next thing to examine is seats.

**What to check:** whether the organization has enough purchased seats that are still free to add these members.

**Resolution:**

1. Open Organization settings > Organization and access and read the number of available seats.
2. Purchase additional seats if that number is too low.
3. When seats are available, return to the Organization and access page.
4. Click "Sync now," next to Directory sync (SCIM). This triggers a sync that provisions accounts for the users who had not yet been added as members.

The order matters: obtain the seats first and click "Sync now" afterward, so that the sync has seats to give to the waiting users.